A reviewer tightening the KMS key policy for a customer-managed encryption key (CMEK) on Claude Platform on AWS might propose an IP-based restriction or an `aws:SourceAccount` condition. Neither should go in, and for `aws:SourceAccount` the reason is that Anthropic sends nothing but the source ARN when it calls the key. Scoping is still needed, because `aws-external-anthropic.amazonaws.com` is common to every organization on Claude Platform on AWS. What limits it to workspaces in your organization's AWS account is `aws:SourceArn`, kept on both service principal statements.